# Review checklist for a Zoom recording integration

This checklist compares an implementation against the Recording & Transcription guide of the Zoom plugin, a partner-built Claude plugin in Anthropic's knowledge-work-plugins repository.

**Account and app setup**

- Is cloud recording enabled on the Zoom account?
- Does the app hold the `recording:read` scope?
- Is there a webhook endpoint for the `recording.completed` event?

The guide lists these three items as prerequisites.

**Video download**

- Does the code select files whose `file_type` is `MP4`?
- Does the axios request to `file.download_url` set `responseType: 'stream'`?
- Is `response.data` piped into a writer made with `fs.createWriteStream`?
- Does the function return a promise tied to the writer's events?

```javascript
const writer = fs.createWriteStream(`recordings/${meetingUuid}.mp4`);
response.data.pipe(writer);

return new Promise((resolve, reject) => {
  writer.on('finish', resolve);
  writer.on('error', reject);
});
```

In the guide's example, `finish` resolves the promise and `error` rejects it.

**Transcript through the REST API**

The guide offers this call as an alternative to taking the transcript file from the webhook.

- Does the code send `GET https://api.zoom.us/v2/meetings/{meetingUuid}/recordings` with a Bearer token?
- Does it search the response's `recording_files` for the entry whose `file_type` is `TRANSCRIPT`, and download that entry when one is found?
- Is the meeting UUID encoded twice? The guide says that double encoding is needed when the UUID contains `/` or `//`, and its example applies `encodeURIComponent` two times.

```javascript
const encodedUuid = encodeURIComponent(encodeURIComponent(meetingUuid));

const response = await axios.get(
  `https://api.zoom.us/v2/meetings/${encodedUuid}/recordings`,
  { headers: { 'Authorization': `Bearer ${accessToken}` } }
);

const transcriptFile = response.data.recording_files.find(
  f => f.file_type === 'TRANSCRIPT'
);
```